**What's the `metadata` block in the Field monitor agent?**

While reading through the frontmatter of the Field monitor template I hit a `metadata` key at the bottom. What's in it, and how should it be written?

**Answer:** It is a tag on the agent that names the template. The Field monitor quickstart for Claude Managed Agents, which scans software blogs and writes a weekly brief, includes this in the YAML frontmatter of `agent.md`, its agent definition file:

```yaml
metadata:
  template: field-monitor
```

The block holds a single pair, with the key `template` and the value `field-monitor`. The value is lowercase and hyphenated, unlike the agent's `name`, which is `Field monitor`. `metadata` is a top-level frontmatter key, placed after `tools` and just before the closing `---` line.